**Q: After years of advising, I'm wary of first documents that read like a pitch. As I understand it, the "What We Reviewed" summary from the Claude for Financial Advisors prospect-intake skill is just a record of what came in. Have I got that right?**

You have. The prospect summary template in Anthropic's Claude for Financial Advisors plugin ends with an italic note that says so: "This confirms what was received and reviewed. It is not an investment proposal, allocation recommendation, fee quote, or performance projection — those come separately once the full proposal is built." The note rules out four readings of the document (proposal, allocation recommendation, fee quote and performance projection) and places all of them at a later stage, once the full proposal is built.